Two chats on Claude Haiku 5.5 might break at different turns, one losing a little reasoning and the other a lot, yet both trace back to the same habit: the application injects a per-turn reminder and later strips it. That habit rewrites content already sent to the Claude API, so the `thinking` blocks after it fail the preserved-thinking check. The migration classifies the habit itself, placing it in tier 2 (fixable), and does not grade either chat. This label on the cause is its severity tier.